The simple Python streaming loop for custom tools in Claude Managed Agents is a single pass over a session's event stream that branches on each call's `evaluated_permission`:

```python
with client.beta.sessions.events.stream(session.id) as stream:
    for event in stream:
        match event.type:
            case "agent.custom_tool_use":
                match event.evaluated_permission:
                    case "allow":
                        ...
                    case "ask":
                        ...
```

This loop has no handling for a dropped stream or a process restart. It also stops when a tool raises an error or when sending an event to the session fails.